# Briefing: setup and operations guidance in zoom-general

`zoom-general` is the cross-product skill of the Zoom plugin, a partner-built Claude plugin kept under `partner-built/zoom-plugin` in the anthropics/knowledge-work-plugins repository on GitHub. It is background reference material, marked `user-invocable: false`, and it tells Claude to prefer the plugin's workflow skills first and to use this file for shared platform guidance and routing detail. Part of that shared guidance concerns getting a Zoom integration started and checking it.

For checking, the skill ships a file called `RUNBOOK.md`. Listed under the Operations heading, it is a preflight and debugging checklist sized at 5 minutes. Related help sits in `references/known-limitations.md`, on known limitations and quirks, and `references/sdk-logs-troubleshooting.md`, on collecting SDK logs.

For getting started, the skill sets out three requirements. The developer's Zoom account must be Pro, Business or Enterprise. An app must exist in the Zoom App Marketplace, found at marketplace.zoom.us. The developer must also hold OAuth credentials, which consist of a Client ID and a Secret.

The Marketplace app comes from a five-step Quick Start. A developer opens marketplace.zoom.us and clicks **Develop**, then **Build App**. The third step is selecting an app type, and the fourth is configuring OAuth and scopes. Copying the credentials into the developer's own application is the fifth and last step. Two reference files support this sequence: `references/marketplace.md` explains navigation of the Marketplace portal, and `references/app-types.md` guides the app type decision.

The skill also lists three external resources: the official docs at https://developers.zoom.us/, the Marketplace at https://marketplace.zoom.us/ and the developer forum at https://devforum.zoom.us/.